**Q: HTML dashboards aren't new. Why didn't the International Rescue Committee have developers build these before it used Claude?**

Cost and scale were the reasons given by Kristy Crabtree, global lead of technology for programs at the International Rescue Committee (IRC). She said building and customizing an HTML dashboard the traditional way "would have required engineers involved in the process." She continued: "It would have been costly, and given the number of facilities that would need unique visualizations, we just wouldn't have gone down that road." In its Claude Enterprise pilot, Claude let the IRC team prototype and adapt the tool directly, at a scale that Anthropic's case study says would otherwise have been out of reach.